**Q: I've been asked to set up an AI steering committee at our retail company. Who should sit on it?**

A: Anthropic's Enterprise AI Transformation Guide for Retail says the committee should represent critical business functions and decision-making authority, and it names five kinds of member. The CEO or another C-suite sponsor is there to remove organizational obstacles. Functional leaders bring an understanding of operational realities. Technology executives grasp implementation requirements. Finance representatives track ROI (return on investment) and manage budgets. Legal or compliance leaders can establish governance frameworks. According to the guide, successful change management begins with assembling this group.